A subtitle studio shows `claude-opus-5-6` three candidate translations per line and expects A, B or C back. Whenever validation fails, its pipeline resends the identical request, and some lines fail repeatedly.

The response's `stop_reason` in the Claude Messages API indicates which recovery fits. With `max_tokens`, the response might have no `text` block at all, so raise `max_tokens` before resending. With `refusal`, Claude declined to respond, and the request can be retried on another model. For any other value, send the request again or report the failure. A Python sketch:

```python
answer = next(
    (block.text.strip() for block in message.content if block.type == "text"), None
)
if answer not in ("A", "B", "C"):
    if message.stop_reason == "max_tokens":
        action = "raise max_tokens and resend"
    elif message.stop_reason == "refusal":
        action = "retry on another model"
    else:
        action = "resend or report the failure"
```